**Seven days, Escape, or a cancel request: ending repeated prompts in Claude Code**

Seven days is how long a Claude Code prompt repeating on a fixed interval keeps going if nobody cancels it; to end it earlier, ask Claude to cancel it. When the repetition is self-paced instead, pressing Escape during the wait before the next run halts it. Both rules belong to loop, the Claude Code feature for polling external things such as a deploy or CI run.